**Claude Models on Google Cloud (Anthropic managed)** puts the Claude API within reach of a Google Cloud project. Anthropic runs the API, and your project is the way in. Google Cloud takes care of two things for this offering: access and billing. Google Cloud has two offerings for Claude, and "Anthropic managed" is the label that identifies this one.